Site managers at a construction firm add home-grown instruction packs so Claude can draft daily progress reports, and an IT developer has been opening each upload by hand to see what is inside. The packs are custom Agent Skills, and the firm is a Claude Enterprise organization.

Claude Enterprise organizations can switch on Skill content scanning, which applies to custom Skills uploaded in claude.ai and Claude Cowork. The managers' uploads in those two products fall within it. The coverage stops there: a Skill uploaded through the Skills API (the `/v1/skills` endpoints) or through the Claude Console is not scanned. The developer's own estimating tool uploads a subcontractor's Skill through the Skills API, so turning on scanning does nothing for that one. She audits it herself, reviewing `SKILL.md`, the scripts, and every other bundled file before use.